A Go module from a host like `go.example.com`, outside the well-known public module hosts, should be installed while the session is running when a Claude Managed Agents (beta) environment uses `limited` networking. Timing is the reason. The agent has to run `go env -w` to set `GOPRIVATE` or `GONOSUMDB` first, and preinstalled modules arrive earlier than any such command. That makes the environment's preinstall field, `packages`, the wrong place for these modules.